**Which goes first: rerouting the customer's requests or removing their eligibility mark?**

*I was going to unset the attestation and let Anthropic handle the rest, since I thought the mark works as the ZDR toggle.*

Reroute first. The mark on a Claude API user profile, `efs_edc_20261119` in `policy_attestations`, tells Anthropic that you established the end customer's eligibility for zero data retention (ZDR). Taking it away doesn't stop that customer's requests from being sent with ZDR; stopping them is your job. So step one is to quit sending their requests with ZDR, and only afterward do you update the profile and set the key to `null`. Before removing it at all, check whether the customer has Enterprise Frontier Safeguards through you, because in that case the mark stays.